A developer reading through a handoff schema finds the time a defect was detected and the time blame was assigned, but no field for when the quote request went out. She suspects an omission and considers adding one.

In the supplier-caused flag contract of Anthropic's claude-for-manufacturing plugin, the gap is deliberate. `rfq_issued_at` belongs to `supplier-quote-request`, the skill that consumes the flag, and a consumer cannot write back into a payload it received without reversing the direction of flow the contract is built on. That skill records the stamp in its own sourcing record. The flag carries only the two stamps that exist at the moment it is emitted, `escape_detected_at` and `determination_made_at`. The contract calls this "the only arrangement where each stamp is written by the skill that actually owns the event."